Which models can a courier firm try without rewriting its dispatch bot? The bot clicks through a route-planning program and declares the computer use tool as `computer_20251124`, a beta version sent with the `computer-use-2025-11-24` header.

That version is for Claude Fable 5.1, Claude Fable 5, Claude Mythos 5.1, Claude Mythos 5, Claude Opus 5, Claude Opus 4.8, Claude Opus 4.7, Claude Opus 4.6, Claude Opus 4.5, Claude Sonnet 5 and Claude Sonnet 4.6. Claude Opus 4.5 is deprecated on Anthropic-operated platforms.

On Amazon Bedrock the choice is wider: Claude Fable 5.2, Claude Mythos 5.2, Claude Opus 5.5, Claude Sonnet 5.5 and Claude Haiku 5.5 also accept it with the same beta value. The platform matters, because Claude Opus 5.5 on the Claude API accepts only `computer_toolset_20260801` and returns a 400 error for earlier versions.